**`autoUpdate`: the order Claude Code checks for a plugin marketplace**

`autoUpdate` is the value that determines whether Claude Code automatically refreshes a plugin marketplace and updates the plugins installed from it. Claude Code uses the first of these that applies:

1. `autoUpdate` on the marketplace's `extraKnownMarketplaces` entry in a settings file
2. `autoUpdate` on its entry in `known_marketplaces.json`, the record of fetched marketplaces under `~/.claude/plugins/`
3. The default for that marketplace

Once one of them applies, the later ones aren't consulted.